**The STS `GetCallerIdentity` check before `awsAuthRefresh`**

`GetCallerIdentity` is the AWS STS call that Claude Code on Amazon Bedrock makes before it runs the command in `awsAuthRefresh`, the setting that refreshes expired AWS credentials. The call confirms that the credentials really are expired. If they still work, Claude Code skips the refresh command. The check travels through your proxy configuration, and it honors the `HTTPS_PROXY` and `NO_PROXY` environment variables.